**Q: Planning a thin proxy that relays my front end's calls to the Claude API with all headers intact. Any catch?**

Yes, the `Origin` header. A request forwarded as it is keeps the `Origin` that the browser added, and the Claude API treats it as coming from a browser even though your server sent it.

The browser rules then apply. The API accepts the request only with `anthropic-dangerous-direct-browser-access: true`, and settings such as legacy zero data retention (Legacy ZDR) or HIPAA readiness block it regardless, returning a 401 `authentication_error` for a valid credential.

Design the proxy so that it creates a new request to the Claude API for each call that starts in a browser, instead of passing the original along.